What stops an agent's workflow script from reading environment variables or opening a network connection on a self-hosted Claude Managed Agents server? It is not a sandbox, because none exists around this code. With dynamic workflows (beta), the script shares the server's process, which no other agent-written code does. The protection comes from an interpreter, which also denies access to files, credentials, other programs and other sessions. Organizations that can't accept this arrangement should not keep the feature on.